To keep sublease summaries consistent in structure, Anthropic's example prompt for Claude Opus 5.6 opens with the details to extract, one per line, and then gives these format instructions:

```
Provide the summary in bullet points nested within the XML header for each section. For example:

<parties involved>
- Sublessor: [Name]
// Add more details as needed
</parties involved>

If any information is not explicitly stated in the document, note it as "Not specified". Do not preamble.
```

The `<parties involved>` block demonstrates the desired shape, and "Not specified" marks whatever the agreement does not state explicitly. The agreement's text comes last, after the label "Sublease agreement text:".